Seven platforms can show the notes that supported Claude models write between tool calls, all in beta: Microsoft Foundry, the Google managed and Anthropic managed forms of Claude Models on Google Cloud, Claude Platform on AWS, Amazon Bedrock, Amazon Bedrock (bedrock-runtime) and the Claude API. One has a specific rule on where the beta goes. A bedrock-runtime request for progress updates puts `thinking-display-updates-2026-08-18` in the body, inside the `anthropic_beta` array.